`--debug` and `--debug-file <path>` are the Claude Code flags that write a debug log. Pass either one when you start Claude Code from your shell. `--debug` turns the log on, while `--debug-file` also lets you choose where the file goes. This command writes the log to `./mod-debug.log` while loading a mod from the `./first-mod` directory:

```bash
claude --debug-file ./mod-debug.log --plugin-dir ./first-mod
```